**Case study: three departments, three file formats**

An internal tools team had a working Python SDK script that made slide decks with the Claude Messages API. It called `claude-opus-5-6` with the `pptx` Agent Skill, one of the pre-built Skills that give Claude document-creation expertise. When the user message asked for a presentation, Claude matched the task to the PowerPoint Skill automatically, loaded the Skill's full instructions, and ran its code. That loading step is the second level of progressive disclosure, the scheme in which Claude first discovers Skills by name and description only.

Three new requests then arrived, and each needed two edits: the `skill_id` in `container.skills` and the prompt.

Sales wanted a spreadsheet. The team switched to `xlsx` and wrote "Create a quarterly sales tracking spreadsheet with sample data", a plain task description that states the wanted content.

```python
container={
    "skills": [{"type": "anthropic", "skill_id": "xlsx", "version": "latest"}]
},
```

Communications wanted a Word document, so the ID became `docx`. Its prompt fixed the length: "Write a 2-page report on the benefits of renewable energy". Billing wanted a PDF, which called for the `pdf` Skill.

All three variants kept the code execution tool, which Skills require:

```python
tools=[{"type": "code_execution_20250825", "name": "code_execution"}],
```

One engineer noticed that Anthropic's examples use `code_execution_20260521` and asked whether the new formats forced a version change. They did not. Any current code execution tool version satisfies the Skills requirement, and both of these versions work. The team recorded that a future switch should take its `type` value from the code execution tool page.